An AI pipeline that consumes live Zoom media through RTMS (real-time media access) needs connection details, and those arrive by webhook. The webhook handler is the second step, though. It is preceded by configuring an RTMS app in the Marketplace, where three streams are turned on: audio, video and transcript. This order, app configuration first and webhook handling second, is how the AI Integration guide of the Zoom plugin for Claude in anthropics/knowledge-work-plugins sets up RTMS for AI.